A team lead reviewing a pull request sees a colleague switch on a Mac setting "just in case" the agent ever needs to open a link. She asks how much protection that gives up. The setting is `allowAppleEvents` in Anthropic Sandbox Runtime (srt), which re-enables Apple Events and Launch Services open requests on macOS. Once it is on, a sandboxed command can launch arbitrary applications with no user prompt, and the launched applications run entirely outside the sandbox. For that reason the option removes code-execution isolation; it does not merely weaken it. It should be enabled only when commands inside the sandbox genuinely need to open URLs or applications. A speculative future need falls short of that, so she asks for the change to be dropped.